Copying a folder of MicroPython `.py` files onto an M5Stack board's `/flash/` involves two extra actions in Anthropic's cwc-makers plugin. If `boot.py` is about to be overwritten, the existing copy is first saved as `boot_uiflow.py`. If the bundle includes a `main.py` at its root, the `boot_option` key is written to NVS. The upload itself travels over the device REPL in paste mode. All of this is handled by `install_apps.py`, one of the m5-onboard skill's scripts.